**Is there a recommended end-to-end process for choosing a Claude model and effort setup, from first test to production?**

Anthropic describes four steps:

1. Take a few tasks from production logs, weighted like real traffic. Write an outcome check for each one and record cost per task next to the score.
2. Baseline the model tiers across effort levels, not only the default, and plot score against spend.
3. Add a multimodel strategy only when the curve shows a gap that effort can't close. Choose the one that fits, then re-run the suite.
4. Before cutover, run the winning configuration in shadow on a slice of traffic, and keep the suite running afterward.

A multimodel configuration, such as an advisor or an orchestrator pairing, has to beat the single model's whole curve from step 2.